**The aliases `SDK_KEY` and `SDK_SECRET`**

`SDK_KEY` and `SDK_SECRET` are aliases that some samples use in place of the standard Zoom Cobrowse SDK keys, as noted in the Cobrowse SDK reference of the Zoom plugin for Claude (`anthropics/knowledge-work-plugins`). `SDK_KEY` corresponds to `ZOOM_SDK_KEY`, the key used for SDK identity, and `SDK_SECRET` corresponds to `ZOOM_SDK_SECRET`, the key used for SDK auth signing. The reference's advice for these alternative names is brief: "normalize internally."